**The `form_completion` analytics event**

`form_completion` is the event that the Form Completion Assistant use case, in the partner-built Zoom plugin of Anthropic's knowledge-work-plugins repository, sends through `analytics.track` to measure how effective Zoom Cobrowse SDK assistance is. It carries eight fields. The two durations are in seconds, and `completionRate` is 1 for a completed form and 0 for an abandoned one.

```javascript
const metrics = {
  formType: "loan_application",
  assistanceRequested: true,
  assistanceDuration: 420, // seconds
  stepWhereHelpRequested: 2,
  completionRate: 1,       // 1 = completed, 0 = abandoned
  timeToComplete: 1200,    // seconds
  fieldsModified: 18,
  validationErrors: 2
};

analytics.track("form_completion", metrics);
```